A controller at an architecture firm keeps typing the same reminders to his assistant: format numbers the house way, keep slide bullets short. These are standing preferences, and he wants to state them one time.

Claude for Excel and Claude for PowerPoint have a feature for this called instructions. Instructions handle persistent, app-level preferences that should always apply. Anthropic's examples are always using the firm's number formatting in Excel, keeping PowerPoint bullets to one line, and flagging cells that reference hardcoded assumptions.

An instruction is set once and then applied automatically, without additional prompting. The controller would set the number formatting rule for Excel and the one-line bullet rule for PowerPoint, then leave both out of his daily requests. If he is unsure how to phrase a rule, Claude can help write instructions, and it can help edit them too.